A systems administrator wants usage for both Claude Desktop and Claude for Microsoft 365. His workaround is two curl calls whose results he adds together, and curl also trips over the square brackets in his URLs.

The Claude for Government Analytics API (beta) handles both products in one call. Any query parameter whose name ends in `[]` takes several values when it is repeated, as in `products[]=desktop&products[]=m365`. With curl, `--globoff` is needed so that curl doesn't interpret the `[]` itself:

```bash
curl --globoff \
  "https://<claude-for-government-host>/gateway-api/v1/organizations/analytics/usage?starting_at=2026-10-31T00:00:00Z&products[]=desktop&products[]=m365" \
  -H "x-api-key: <your-admin-api-key>" \
  -H "anthropic-beta: analytics-usage-cost-2026-08-24"
```

Repetition works the same way for the other bracketed parameters, `group_by[]`, `models[]`, and `actor_ids[]`.